Agent teams can stay on in Claude Code even after a user disables them in their own `settings.json`. A shell export is not the culprit, because the user-level `0` beats it. The places to look are those applied later: project settings, local settings, or a `--settings` payload with an `env` value of `1`. Last of all come managed settings, and when an organization has enabled the experimental feature there, the fix is to ask an administrator. The variable in each case is `CLAUDE_CODE_EXPERIMENTAL_AGENT_TEAMS`.